**Q: We install Python packages through an internal mirror. Can the ops image in the openshell-policy quickstart use it, and what if I'd rather use PyPI?**

Both cases are handled. In the openshell-policy quickstart of Anthropic's claude-quickstarts repository, `make ops-image` builds the ops container, which is where the NVIDIA OpenShell CLI, the prover, `ant` and agentpolicy run when the gateway is in Docker. The image is built from hash-locked packages. Two settings control where those packages come from. `PIP_CONF` names a package mirror, which fits your situation. `PUBLIC_INDEX=1` allows PyPI. In the bring-up order, `make ops-image` comes after `make dev` and before `make pki` and `make gateway-up`.